**Troubleshooting: Claude in Slack says something is out of reach**

You ask Claude for something in a Slack channel and it replies that it can't get to it. The first thing to suspect is a missing grant: the channel probably was never given access to that resource. In Claude Tag, what Claude can use inside a channel is determined by the channel's connections, and an admin is the one who sets them.